After a model upgrade, a chess-lesson commentary service in C# starts getting 400 errors on every Claude API call. It had run on Claude Sonnet 4.6 with a fixed token allowance for reasoning, and only the model name changed, to Claude Sonnet 5. The allowance is the cause.

In the Anthropic C# SDK that setting is `new ThinkingConfigEnabled { BudgetTokens = N }`. It is deprecated on Opus 4.6 and Sonnet 4.6, which is why the old deployment still ran. On Fable / Mythos 5/5.1/5.2, Opus 4.7+ and Sonnet 5+ it is removed, and sending it returns a 400. The replacement on all these models is adaptive thinking, in which the model decides when and how much to think. The line in `MessageCreateParams` becomes:

```csharp
Thinking = new ThinkingConfigAdaptive { Display = Display.Summarized },
```

`Display.Summarized` is an opt-in that returns thinking text.